**Why does my Skills call reject the `container` argument?**

*I'm calling `client.messages.create()` in Python and trying to pass `container` with the xlsx skill. Am I using the wrong method?*

You are. Skills on the Claude API (packages of instructions, code and resources that Claude loads for a task) are requested through the `container` parameter, and that parameter exists only in the beta API. The Claude Cookbook's "Introduction to Claude Skills," published October 14, 2025, says to call `client.beta.messages.create()` and not `client.messages.create()` for any request that uses Skills. Switch the method in the Anthropic Python SDK and keep `container` where it is:

```python
response = client.beta.messages.create(
    model="claude-sonnet-4-6",
    max_tokens=4096,
    container={"skills": [{"type": "anthropic", "skill_id": "xlsx", "version": "latest"}]},
    tools=[{"type": "code_execution_20250825", "name": "code_execution"}],
    messages=[{"role": "user", "content": "Create an Excel file..."}],
    betas=["code-execution-2025-08-25", "files-api-2025-04-14", "skills-2025-10-02"],
)
```